**Briefing: the Google Merchant Center - Automations.app plugin**

Google Merchant Center - Automations.app is a plugin listed in the Claude marketplace on claude.com, at claude.com/marketplace/plugins/google-merchant-center-automations-app. Its listing describes three kinds of work, two kinds of input and one count of contents.

*What it does.* According to the listing, the plugin's first job is auditing product feeds. Its second is diagnosis, and the listing names two problems that it diagnoses: disapprovals, and missing visibility in free listings. Its third is prioritization, meaning that it puts fixes in order of importance. The fixes fall into three areas, which are the catalog, shipping and promotions.

*What it works from.* The listing gives two inputs. One is an export from Merchant Center. The other is a report, which the listing qualifies in two ways: the report is authorized, and it is read-only. The two inputs are joined by "or", so they are presented as alternatives.

*What it contains.* The plugin includes 9 skills, all of which the listing describes as instruction-only. The closing sentence of its description reads: "Includes 9 instruction-only skills."

The verbs that the listing uses for the plugin's work are audit, diagnose and prioritize, and the data behind that work comes from Merchant Center exports or authorized read-only reports.